**I annotated the service account, so every pod in that namespace now gets the Azure identity for calling Claude, right?**

No, each pod has two requirements of its own. For Entra Workload Identity on Azure Kubernetes Service (AKS), the pod must carry the label `azure.workload.identity/use: "true"` and name the annotated service account in `serviceAccountName`:

```yaml
apiVersion: v1
kind: Pod
metadata:
  name: inference-worker
  namespace: inference
  labels:
    azure.workload.identity/use: "true"
spec:
  serviceAccountName: claude-inference
  containers:
    - name: app
      image: your-registry/inference-worker:latest
```

With both in place, the `azure-workload-identity` webhook injects `AZURE_FEDERATED_TOKEN_FILE`, `AZURE_CLIENT_ID` and `AZURE_TENANT_ID`. The first points to the Kubernetes-projected service account token, which the workload redeems for a Microsoft Entra token before exchanging that for a Claude API access token.